A researcher in a company's internal tools group, Aiko, is building a collection of questions written by real people. She assumes that with Claude's answers blanked out, everything left in the logs came from a human.

The OpenTelemetry export of Claude Desktop on third-party (3P) doesn't support that assumption. Setting `OTEL_LOG_ASSISTANT_RESPONSES` to `0` in Claude Code's managed settings (Claude Desktop 2.37337.1 or later) redacts model response text, but it doesn't redact other text that Claude writes.

Two examples affect Aiko. When `toolDetails`, the category for tool input arguments, is listed in `otlpContentCapture`, a `tool_result` event holds the input that Claude wrote for the tool, whole or in part. Some of Claude's text also arrives as a prompt in a `user_prompt` event, such as a message that Claude sends from one Code session to another. She can't treat every `user_prompt` event as human writing.